**Q: Quick one on the car insurance example in Anthropic's customer support agent guide for Claude: are any `get_quote` inputs optional? Is `year` a string?**

No on both counts. The tool's `input_schema`, which describes the arguments the tool takes, marks all five properties as required:

```python
"required": ["make", "model", "year", "mileage", "driver_age"],
```

Only `make` and `model` are declared as `"string"`. The remaining three, `year`, `mileage` and `driver_age`, are `"integer"`. Every property also carries a one-line description, as in these entries from the Python definition:

```python
"year": {
    "type": "integer",
    "description": "The year the vehicle was manufactured.",
},
"mileage": {
    "type": "integer",
    "description": "The mileage on the vehicle.",
},
```

The `model` property refers to the vehicle's model, and `driver_age` is described as "The age of the primary driver."